At a game studio, build engineer Mei-Lin has Claude Code send shell commands to a checking service before they run. The service is still experimental, and she wants to state outright what happens to the command when the check itself fails.

Claude Code's HTTP hooks, which POST event data to a URL, have an optional `onFailure` field for this. It decides whether the action that triggered the hook goes ahead when the hook fails, and it takes one of two values: `"continue"` lets the action proceed, and `"block"` stops it. Mei-Lin prefers that an unchecked command not run, so she picks the second:

```json
{
  "type": "http",
  "url": "https://hooks.example.com/pre-tool-use",
  "onFailure": "block"
}
```

The field requires Claude Code v2.1.295 or later, so she confirms her team's installed version first.